Someone continuing an existing Claude Tag thread after Notion has been connected should ask Claude to use Notion by name, since that is how such a thread gets to use the service. Starting a fresh thread in a channel with the connector on needs no such request, because new threads pick up the Notion connector automatically.